**Q: I'm writing a curl script for Claude Enterprise spend limits. An older example I saved has no version header, but the current guide does. Which is right?**

Follow the current guide and send `anthropic-version`, the header that states which API version a request uses. On September 1, 2026, the guides for several endpoint families began showing it: the Claude Enterprise endpoints of the Admin API (user management and spend limits), the Claude Enterprise Analytics API, and the Compliance API.

Include the header on every request to these endpoints, just as you do in the rest of the Claude API. If you have other scripts built from older examples for user management, analytics, or compliance exports, add it to those too.